**Q: AD FS here. Our relying-party identifier is a `urn:` value, not an https URL. Will Claude Desktop's OIDC resource setting take it?**

It will on v2.9939.2 or later. Claude Desktop v2.9939.2 (2026-09-24) changed the third-party (3P) setting `inferenceIdpOidc.resource` to also accept an identifier that has a scheme of its own and isn't a web address, such as an AD FS relying-party identifier (`urn:…`). The same applied to `inferenceGatewayOidc.resource` in existing gateway configurations. Such an identifier is sent exactly as written, so enter it precisely as your identity provider expects it. URLs and values without a scheme behave as they did before the release.